**`client.organization.telemetryDestinations.list` and `.delete`**

`client.organization.telemetryDestinations.list({ ...params })` in the Anthropic TypeScript SDK lists an organization's telemetry destinations. It calls GET /v1/organizations/telemetry_destinations and returns a `TelemetryDestinationsPageCursor`. `client.organization.telemetryDestinations.delete(destinationID)` deletes one destination, calling DELETE /v1/organizations/telemetry_destinations/{destination_id} and returning a `DeletedTelemetryDestination`. The destination ID is the sole argument of `delete`.

```ts
await client.organization.telemetryDestinations.list({ ...params });   // TelemetryDestinationsPageCursor
await client.organization.telemetryDestinations.delete(destinationID); // DeletedTelemetryDestination
```